**`partial_json` under eager input streaming**

`partial_json` holds the tool-input fragments that a client accumulates from a Claude API stream. For a tool defined with `eager_input_streaming: true`, the API neither validates nor coerces the parameter before sending it. The accumulated text can therefore fail in two ways: it can end mid-parameter because the response reached `max_tokens`, or it can be invalid JSON that the model emitted. One exception applies on Claude Opus 5.6 and Claude Sonnet 5.6, where a tool that also sets `strict: true` is still checked and its input can arrive all at once at the end.